A ski resort's rental desk asks guests about height, skill level, and terrain, then wants a gear recommendation as a typed object. The counter software is written in C#, the mobile backend in Java, and both currently convert reply text from `claude-sonnet-5-5` into classes by hand.

Their conversations run on message threads, a beta feature (header `message-threads-2026-08-12`) where the server holds the history and each request adds only new messages. In both languages the type is tied to the SDK helper at creation. C# names it as the type argument:

```csharp
client.Beta.Messages.Thread<T>(...)
```

Here `T` is the recommendation class. Java creates the helper with `thread(...)` and names the class in the output configuration:

```java
outputConfig(MyClass.class)
```

The class has to cover everything the desk will need, since a later turn on the same thread can't change the output format.